`name` and `description`, the YAML frontmatter fields of a custom Agent Skill's `SKILL.md` file on Claude Platform, share one prohibition: neither may contain XML tags. `SKILL.md` is the required file in the Skill's directory. The `description` field carries two more limits of its own. It cannot be empty, and its length may not exceed 1,024 characters.